**Q: I think the `env` values in Claude Code's HIPAA settings example win over whatever a developer exports in their terminal shell. Right? And what do they set?**

Right: in a terminal, managed `env` values overwrite the shell. When Claude Desktop or a runner starts the session, though, its launch environment takes precedence.

The block sends OpenTelemetry metrics and events to your organization's collector with prompt text, response text, tool details, tool content and raw API bodies turned off. It routes traffic through your proxy. It also turns off error reports, `/feedback`, the feedback survey and `/install-github-app`.